**Do I send the user to remove in a JSON body?**

I assumed that deleting a workspace member in the Claude API meant sending something like `{"user": ...}` in the request body. What does it actually expect?

**Answer:** The user goes in the URL. The Claude API's beta Delete Workspace Member endpoint takes two path parameters, both strings:

- `workspace_id` is the ID of the Workspace.
- `user_id` is the ID of the User to remove.

They fill the two slots in `/v1/organizations/workspaces/{workspace_id}/members/{user_id}`, and you call that path with the `DELETE` method. The documented curl example sends no body at all, only the URL with both IDs and two headers. A workspace ID looks like `wrkspc_01AbCdEfGhJkLmNpQrStUvWx` and a user ID looks like `user_01WxYzAbCdEfGhJkMnPqRsTu`.